A score of 72.9% set a new high on Cursor's internal coding benchmark, CursorBench, according to the customer story Anthropic published about Cursor on July 17, 2026. The benchmark's tasks mimic the messy, underspecified prompts engineers really write. The model that reached the figure, running at Max effort, was Claude Fable 5.